# Design note: keeping Claude Code background sessions in the right directory

Several Claude Code background sessions can run at once under agent view, the research-preview screen that `claude agents` opens. Four changes between v2.1.221 and v2.1.227 addressed where those sessions start, what they edit, and what gets removed.

## Asking for trust first

`claude agents` once opened without asking about the directory, so dispatched sessions ran somewhere the user had never been asked to trust. Version 2.1.225 put the workspace trust dialog, the one `claude` shows on startup, ahead of agent view in any untrusted directory. Accepting saved trust for that workspace, and declining exited without opening agent view.

## Changing the target only on selection

The dispatch target is the directory where the next dispatched session starts. With the list grouped by directory, moving the mouse over another project's session used to change that target silently. After v2.1.225, a hover only highlighted the row. Arrow-key selection and clicks still changed the target.

## Separating a fork's edits

`/fork` creates a copy of a conversation. That copy originally received no isolation instruction and could edit the worktree or checkout that the original was still working in. Version 2.1.221 instructed the copy to create its own worktree before making code changes, to stay out of the original's worktree, and to base a new branch on the original's branch when its task builds on that work.

## Refusing to delete an occupied worktree

Deleting a session used to remove its worktree even while another session worked there. From v2.1.227, both the session and the worktree were kept while another live Claude Code session ran inside that directory. Agent view marked the row `not deleted` and gave the reason in the footer. `claude rm` printed `kept <id>` with a reason naming the other session's process ID.